The same API key works from a terminal script but fails from the web page of a flashcard maker, where JavaScript calls the Claude API directly. The 401 message begins `CORS requests are not allowed for this Organization`.

Despite the status code, the credential is not the problem. Browsers add an `Origin` header to the request, and a setting on the organization or workspace blocks requests sent directly from a browser. That explains why the terminal script succeeds while the page does not.

Adjusting headers, swapping keys or otherwise changing the browser request will not fix it. Send the request from your own back end instead: the page posts the student's notes to the flashcard maker's server, the server calls the Claude API, and it passes the generated cards back to the page.